**Q: I was browsing the On-Call Kit repo on GitHub and opened INC-2047.md. It reads like a chat thread about a broken docs build. That's a made-up example and not a real outage, right?**

Right. The file `test-fixtures/corpus/threads/INC-2047.md` in anthropics/oncall-kit carries the label "FICTIONAL — test fixture" in its heading, which is dated 2026-06-27. In the invented thread, Sam Wu tags @ci-oncall at 08:45 because the docs build is red on main, adding "no alert fired that I can see." Kai Chen picks it up, says it doesn't match the usual patterns, and posts the root cause ("docs build broken by markdown lint version") and the fix ("pinned linter"). At +22m Kai reports metrics back to baseline and resolves it, then leaves a note for next time: "dev report".